# How to Add the Asana Connector to Claude Tag

These steps are for an admin connecting Asana to Claude Tag.

1. **Create the token in Asana.** Set up an Asana seat dedicated to Claude and grant it access to only the projects and teams Claude needs. Generate a personal access token from that seat. This applies on every Asana plan. Asana's guide is at developers.asana.com/docs/personal-access-token.

2. **Open the connect form.** Go to **Organization settings > Claude Tag > Claude's connectors**, click **Add**, and choose **Asana**.

3. **Complete the two fields.**

| Field | What goes in it |
| :- | :- |
| Claude's personal access token | The personal access token from step 1 |
| Allowed websites | `app.asana.com`, already preset |

4. **Include the plugin.** When the form offers to include the Asana plugin, keep that box selected. When it makes no such offer, add the plugin yourself on the **Skills and plugins** tab.

5. **Decide the reach before you save.** The first credential you add for a service from the **Claude's connectors** tab turns on in every workspace and channel the moment it is saved. If Asana should be available in fewer places, settle where the new connector applies now, before the next step.

6. **Save.** Click **Connect**.